How many jobs sit just past the first screenful? A dubbing studio's developer needs that number for a footer under a table of subtitle jobs. The jobs run as Message Batches, which bundle many Claude requests, and the footer has no use for the full history.

Manual paging in the Anthropic Python SDK covers this in three steps. The code requests one page of the paginated list, asks that page whether another follows, and fetches the next one only if so. The page's `data` attribute holds its items, so its length is the count.

```python
first_page = await client.messages.batches.list(limit=20)

if first_page.has_next_page():
    next_page = await first_page.get_next_page()
    print(f"number of items on the next page: {len(next_page.data)}")
```

This version is for the async client, `AsyncAnthropic`. With the synchronous `Anthropic` client, both `await` keywords come out and every other character stays.